# Reference card: three API routes to Claude through AWS

Developers with an AWS account can call Claude through Claude Platform on AWS, which Anthropic operates, or through either of two AWS-operated Amazon Bedrock offerings, `bedrock-mantle` and `bedrock-runtime`.

| | Claude Platform on AWS | `bedrock-mantle` | `bedrock-runtime` |
| --- | --- | --- | --- |
| Base URL | `aws-external-anthropic.{region}.api.aws` | `bedrock-mantle.{region}.api.aws` | `bedrock-runtime.{region}.amazonaws.com` |
| API surface | Claude API, `/v1/{endpoint}` | Messages API, `/anthropic/v1/messages` | Bedrock Converse / InvokeModel |
| Key accepted | Claude Platform on AWS API key | Amazon Bedrock API key | Amazon Bedrock API key |
| Beta opt-in | `anthropic-beta` headers | `anthropic-beta` header | `anthropic_beta` field of the InvokeModel body |
| SDK client | `AnthropicAWS` (beta) | `AnthropicBedrockMantle` | `AnthropicBedrock` or the Bedrock SDK |

**Credentials.** All three routes also accept AWS IAM authentication with SigV4 request signing as the alternative to an API key.

**Feature timing.** New features typically reach Claude Platform on AWS on the same day as the Claude API, and beta features pass through, subject to some feature limitations. The two Bedrock routes follow the Amazon Bedrock release schedule and offer only the beta features that Bedrock supports. A shared header name on `bedrock-mantle` therefore does not imply the same set of betas.

**Client names by language.** The beta client for Claude Platform on AWS is spelled differently across SDKs:

- TypeScript: `AnthropicAws`
- C#: `AnthropicAwsClient`
- Go: `anthropicaws.NewClient()`
- Java: `AwsBackend`
- PHP: `Anthropic\Aws\Client`
- Ruby: `Anthropic::AWSClient`
- Rust: `aws::Client`

Capitalization matters when copying these: `AnthropicAWS` becomes `AnthropicAws` in TypeScript, and Ruby writes `AWSClient` in its class name.